/schedule sets up a recurring task in Claude Cowork when typed in the prompt; opening Scheduled in the Cowork sidebar is the other way in. This example runs /pipeline-review, the Sales plugin's account health skill, across every account each week and gathers red accounts into one digest:

```
/schedule Every Monday at 7am, run /pipeline-review for each account in my book and write the summary to the matching health folder under Accounts. Roll up anything red into one digest at the top.
```